`connection-change` is the session event of the Zoom Video SDK for Web, fired when the connection state changes. Its payload carries a `state` and an optional `reason` string. The five states are `Connected` (successfully connected to the session), `Connecting` (attempting to connect), `Reconnecting` (connection lost, attempting to reconnect), `Closed` (disconnected from the session) and `Fail` (connection failed).

```typescript
client.on('connection-change', (payload: {
  state: 'Connected' | 'Connecting' | 'Reconnecting' | 'Closed' | 'Fail';
  reason?: string;
}) => {});
```